A professional association runs monthly online seminars for its members, and its events coordinator wants the public calendar to reflect new sessions, changes, cancellations and live status. Before briefing a contractor, she asks what Zoom can report about these sessions.

The Zoom plugin, a partner-built Claude plugin in Anthropic's knowledge-work-plugins repository, lists six webinar events in its WebSockets event reference: `webinar.created`, `webinar.updated`, `webinar.deleted`, `webinar.started`, `webinar.ended` and `webinar.registration_created`. The reference gives a description and example payload for the last one only, stating that it is triggered when someone registers for a webinar; the other five appear by name.

Her brief can therefore ask the contractor to check the webinar events the calendar needs in the app's event subscription, and to add `webinar.registration_created` if she also wants to count sign-ups.